The provider's too-long error is what lets a Claude Desktop session recover when its assumed context window is larger than the real limit. If the LLM gateway or the provider accepts fewer tokens than the session assumes, requests beyond that limit fail. The session then compacts, meaning it has the model summarize the conversation, and retries, but only when that error arrives unchanged.